**I passed `mcpServers: {}` to the Claude Agent SDK expecting zero MCP servers, but my claude.ai connectors still show up. What did I miss?**

An empty `mcpServers` object does not suppress claude.ai MCP connectors, and neither does `settingSources`. The Claude Agent SDK loads the connectors when the session authenticates with your claude.ai login. The exception is when `CLAUDE_CODE_OAUTH_TOKEN` holds a token generated by `claude setup-token`, in which case they are not loaded.

Any one of these turns them off:

- Set `strictMcpConfig: true`.
- Set `disableClaudeAiConnectors: true` in settings.
- Set `ENABLE_CLAUDEAI_MCP_SERVERS=false` in `env`.